**Q: I counted nine tools starting with `list_` in the Ex Parte connector for Claude. Is that the right number, and what are they?**

Nine is correct. The Ex Parte connector, which brings U.S. patent-litigation research into Claude for Ex Parte Enterprise users, has these listing tools: `list_bookmarks`, `list_case_dockets`, `list_entity_analytics`, `list_entity_cases`, `list_itc_attachments`, `list_law_firm_attorneys`, `list_patent_records`, `list_recent_cases` and `list_reports`. Two of those names touch on limits of the connector. It reads existing reports and does not generate new ones, and it lets you inspect case dockets but does not automatically update court dockets. Saving bookmarks depends on an optional bookmark permission.